**Decision guide: getting ad data and deciding when a bad number is real**

This guide follows the ad-manager skill in Anthropic's Small Business plugin, which directs how Claude reviews a small business owner's paid ads.

**Is there an ad connector on the account?**

A connector is a live link between Claude and the ad platform. If none exists, use the CSV path and do not present it as second best. The skill names "treating the CSV path as a downgrade" as a gotcha because it expects most owners to lack a connector. An export route that sounds apologetic would, in the skill's words, leave it "broken for the majority of the people using it."

**What should the owner send?**

Claude asks for one file: the last 30 days, exported from the ads platform as a CSV and broken down by campaign.

**What does Claude send back?**

It returns its read of the data and its recommended changes, and for each change it gives the exact clicks the owner needs to make it.

**The data shows one bad week for cost per lead. Is that a real change?**

Cost per lead is ad spend divided by leads produced. The good response modeled in the skill does not react to a single week. It declares beforehand what would count as a real shift, which is cost per lead staying above a named level for three straight weeks. The sample wording is: "If it stays above USD 70 for three straight weeks, that's real and we act." USD 70 is an illustrative figure for the account in that example, whose average cost per lead was USD 54.